"Main branch only" was the whole condition in a draft rule that a pet-adoption matching site wrote for keyless Claude API access from its hosted build service. Plenty of strangers also have a main branch on that service.

A hosted CI service's token issuer serves many customers. A Workload Identity Federation rule on such a shared issuer must name your own organization, project or repository on that platform. Otherwise it would accept tokens from every customer of the issuer. On GitHub Actions, the `repository_id` claim is the way to identify your repository.

The Claude API rejects rules of that open kind on certain shared issuers, such as GitHub Actions and GitLab.com. That check shouldn't be relied on for other issuers. Whichever service the adoption site uses, its `anthropic_federation_rule` in Anthropic's Terraform provider needs a match that names its own project.